The practice profile of the commercial-legal plugin in Anthropic's claude-for-legal repository is a plain text file at `~/.claude/plugins/config/claude-for-legal/commercial-legal/CLAUDE.md`. It records how the contracts team works and can be edited directly for a quick change such as a new fallback, a revised threshold or a name swap. Three commands cover larger or different updates:

```
/commercial-legal:cold-start-interview --redo
/commercial-legal:cold-start-interview --redo <section>
/commercial-legal:cold-start-interview --check-integrations
```

The first runs a full re-interview, the second re-interviews one part, and the third re-checks what is connected.